**Which `EnvironmentWorker` options control memory syncing? I need to tune how often it happens and whether deleted files carry over.**

There are two, for self-hosted workers in Claude Managed Agents (beta).

`memory_sync_interval` (TypeScript: `memorySyncIntervalMs`; Go: `MemorySyncInterval`) is the minimum gap between two syncs of the attached memory stores while the session runs, 15 seconds by default. It sets a floor, not a schedule. The worker checks the interval after each call to a tool that runs in your sandbox and uses no timer, so syncs can be further apart than the value you set.

`memory_sync_deletions` (TypeScript: `memorySyncDeletions`; Go: `MemorySyncDeletions`) decides whether a file that the agent deletes from the local copy is also deleted from the store.